**Reading both the Security posture endpoint and the Activity Feed**

Comparing stored attestation events with current Security posture results requires access to two Compliance API sources. A single scope, `read:org_audit`, grants both. The alternative is a pair: Activity Feed access comes from `read:compliance_activities`, and endpoint access comes from `read:compliance_org_data`. Whichever you choose, the scopes belong on a Compliance Access Key that covers the organization whose results you are comparing.